The API behind Claude's cloud sandboxes is the Managed Agents API. A cloud sandbox is the isolated container in which an agent session runs. This API carries beta status, and its model support is listed as all models on the Claude API, Claude Platform on AWS, and Claude Models on Google Cloud (Anthropic managed). In the Python SDK, its environment calls sit under `client.beta`:

```python
environments = client.beta.environments.list()
```